**Q: MCP tasks in Claude Code on Bedrock: supported? And can I disable them?**

Yes to both. An MCP task is a tool call that an MCP server runs as a task. Claude Code 2.1.319 (November 6, 2026) added terminal support that moves such a call to the background right away and tells Claude the result when it finishes.

The same release changed MCP tasks to work in the terminal without feature-flag fetching. That covers Bedrock, Vertex, Foundry, LLM gateways and sessions with `DISABLE_TELEMETRY`.

To turn MCP tasks off:

```bash
export CLAUDE_CODE_DISABLE_MCP_TASKS=1
```

Don't confuse it with `CLAUDE_CODE_DISABLE_MCP_TASK_BACKGROUND`, also from 2.1.319, which makes Claude Code wait for an MCP task inside its tool call instead of backgrounding it.